**Q: If I type "Create an analytics dashboard," the model should infer that I want something thorough, right? Spelling it out feels redundant.**

Anthropic advises against that assumption. Its article "Best practices for prompt engineering for 2026" says not to assume the model will infer what you want, and gives the key principle as telling the model exactly what you want to see. If you want comprehensive output, ask for it; if you want specific features, list them. The article labels "Create an analytics dashboard" as vague and offers this explicit version: "Create an analytics dashboard. Include as many relevant features and interactions as possible. Go beyond the basics to create a fully-featured implementation." The added sentences request comprehensive features and signal that the model should go beyond the minimum.